**Habits from job queues that don't carry over to workflow runs**

Developers who have operated batch job systems bring expectations to dynamic workflows in Claude Managed Agents (beta, header `managed-agents-2026-04-01`). A workflow run, the execution of a program an agent writes to run many agents in threads, departs from several of them.

*Cancelling a job or a worker.* No event that you send ends a run, although archiving the session can. You can ask the agent to stop its runs. A single thread of a run can't be stopped by ID, and archiving one is refused while the run is open.

*Reading the job definition and worker outputs.* The workflow's code isn't shown to you, though the agent can be asked for the workflow. Also hidden are the agent's tool calls that start and manage runs and the result each thread returns to the workflow.

*Checking every limit in advance.* Some workflow limits aren't published. Exceeding one at the start gives a `workflow_run.error` and no run. Exceeding one midway gives a `workflow_run.error`, after which the run can end with `unknown_error`.

*Polling for status.* Retrieving or listing the session, its threads and their events counts toward the Managed Agents read limit, so follow the session's event stream instead.

*Assuming dedicated capacity.* The threads' model requests draw on your existing Messages API rate limits for each thread's model, next to your other traffic. Leave headroom or request higher limits.

*Summing worker costs for the bill.* Adding the threads' `list_cost` values misses session runtime, and each value is rounded on its own, so the result is incomplete.